# Decision Guide: Missing or Low Funding Data in the S&P Global funding-digest Skill

S&P Global's identifier system maps company names to legal entities. The funding-digest skill, in the partner-built S&P Global plugin of Anthropic's anthropics/financial-services repository, says this mapping works well for most companies but has known failure modes that yield empty results. Its entity-resolution rules apply throughout the workflow to prevent silent data loss. These questions sort out the causes.

**Did `get_info_from_identifiers` return empty or an error?** Then that name doesn't exist in S&P Global. There are three alternatives: the alias in `references/sector-seeds.md`, the legal entity name, or the `company_id`.

**Is the name a brand rather than a legal entity?** Brand names usually work, but some don't. A common pattern is "[Brand] AI" becoming "[Legal Name], Inc.", and the alias table in `references/sector-seeds.md` lists known mismatches.

| Brand | Legal entity name |
|---|---|
| Together AI | Together Computer, Inc. |
| Character.ai | Character Technologies, Inc. |
| Runway ML | Runway AI, Inc. |

**Did the name resolve with the status `"Operating Subsidiary"`?** The company is owned by a parent and will return zero rounds. It appears in the digest only as context, such as "acquired by [Parent]".

**Is the status something else, such as closed or inactive?** The company no longer operates. Historical data may exist, but new activity will not. `"Operating"` is the status that marks a company as safe to query.

**Did the error or low figure come from `get_funding_summary_from_identifiers`?** That tool is faster but less reliable, and it can fail or return incomplete data even when detailed rounds exist. It is acceptable only for quick checks of total raised and round count. `get_rounds_of_funding_from_identifiers` is the primary source and the one to verify against.